Two errors land on the same afternoon for the trust lead at an interactive-fiction publishing tool. Her reply to a safety matter about one studio is rejected with a 403, and her attempt to open a message from another studio's traffic returns a 404.

Her company offers Enterprise Frontier Safeguards (EFS) to its customers on Claude Platform, and in both cases the next move depends on whose bucket is involved.

The 403 came from responding to a Safety Case. If the studio reviews that Safety Case from its own bucket, she leaves the response to the studio.

The 404 came from reading a message. If her company holds the bucket, she looks there for the message's Transcript. If the customer holds the bucket, the customer reviews it.